**Questions and answers on the Gusto plugin for Claude**

**How does a user work with Gusto data through the plugin?**
The plugin's listing in the Claude marketplace says that users ask questions in natural language, build custom reports and create charts in order to uncover trends and insights.

**Does the data have to be exported first?**
Not according to the listing, which states that neither exports nor tool-switching are required.

**Are contractors covered?**
Yes. The plugin's tools, meaning the named operations it makes available to Claude, include six for contractors. Two concern the contractors themselves (`list_contractors` and `get_contractor`), two concern their payments (`list_contractor_payments` and `get_contractor_payment`), and two concern payment groups (`list_contractor_payment_groups` and `get_contractor_payment_group`).

**Which tools operate at the level of the company?**
Five have company or onboarding subjects. They are `create_company`, `get_company`, `get_departments`, `get_company_onboarding_status` and `get_company_onboarding_package`. The last two share the prefix `get_company_onboarding_`, and they differ in whether they refer to a status or a package.

**Does the plugin have anything related to tax credits?**
It has two tools for the R&D tax credit, where R&D stands for research and development. Qualification is the subject of `check_rd_credit_qualification`, and calculation is the subject of `calculate_rd_tax_credit`. The identifiers are not parallel: the first contains `rd_credit` and the second contains `rd_tax_credit`.